**We disabled our webhook endpoint over the weekend for a migration. Did we lose anything about our customers' Enterprise Frontier Safeguards status?**

Possibly. A change that happens while the endpoint is disabled sends you no `user_profile.program_status_updated` event. The same gap exists for any Enterprise Frontier Safeguards (EFS) change from before you registered the endpoint, and for a change whose last delivery retry fails.

The status itself is still readable. Retrieve each affected customer's user profile with `GET /v1/user_profiles/{id}` and read `programs.efs` to see where they stand now. Because these gaps leave no event to react to, a platform that offers EFS on Claude Platform needs a scheduled check as a backstop to its webhooks.